**Q: Our bucket template turns on default retention with Object Lock and rejects uploads that lack an encryption header. AWS accepted the bucket for Enterprise Frontier Safeguards on Bedrock without complaint, so we're good?**

Acceptance doesn't prove that the bucket works. AWS accepts a bucket with those settings, but deliveries to it fail. A bucket for Enterprise Frontier Safeguards (EFS) on Amazon Bedrock must have neither of these:

- an Object Lock default retention
- a bucket policy that denies uploads without an encryption header

Either one is enough to break delivery, and your template sets both. Use a bucket without them. The restriction applies whether the platform or the end customer holds the bucket, so pass it on to any customer who builds their own.